An executive director is drafting the all-staff message that will announce new AI tools, and her first version leans on savings. William Bondurant, CTO of RAINN, the Rape, Abuse & Incest National Network, would steer her elsewhere. Asked by Anthropic what he would tell nonprofit leaders adopting AI for mission-critical work, his first piece of advice was not to let headlines convince them that AI is just about cutting headcount. "If you approach it that way internally, you'll lose your team," he said. He recommended approaching it as automation that frees people to do more of what they're trained to do, which he called a different conversation. RAINN itself uses Claude while committing not to replace its victim services staff with AI.